**Forks and the prompt cache in Claude Code**

A fork in Claude Code inherits the parent's system prompt, tools, and conversation history exactly. Since the prompt cache works by matching the start of a request against recently processed content, the fork's first request reads the parent's cache. A regular subagent differs on this point: it has its own system prompt and tool set, so its first request cannot reuse what the parent cached.